**Q: In the Claude Code HIPAA settings example, how should the telemetry collector be set up alongside our proxy?**

Point `OTEL_EXPORTER_OTLP_ENDPOINT` at your own collector. Then add the collector's host to both `NO_PROXY` and `no_proxy`, the variables that list hosts kept off the proxy, next to `localhost` and `127.0.0.1`.

Listing the collector sends exports straight to it, which matters because a corporate proxy often can't reach an internal host. The two loopback entries keep local HTTP MCP servers and other loopback endpoints off the proxy.

There is one exception. If your proxy is the only route to the collector, don't list the collector's host, and leave only `localhost` and `127.0.0.1` in those variables.